**Design note: organization-wide permission controls in Claude Code**

An administrator has three keys in managed settings for shaping permission modes, the modes that determine what Claude may do without asking. One key chooses a starting point, and the other two take modes away.

```json
{
  "permissions": {
    "defaultMode": "default",
    "disableAutoMode": "disable",
    "disableBypassPermissionsMode": "disable"
  }
}
```

**`permissions.defaultMode` picks the start.** In managed settings it applies to every terminal session in the organization and overrides a developer's value in `~/.claude/settings.json`. The value `default` means Manual mode. A session may begin in another mode until a server-managed value is cached.

**`permissions.disableAutoMode` removes auto mode.** In auto mode, a classifier model reviews actions in place of the developer. A managed default alone leaves that mode reachable, and developers can still switch their terminal sessions into it. Setting this key to `"disable"` takes it out.

**`permissions.disableBypassPermissionsMode` blocks `bypassPermissions`.** That mode runs nearly everything without prompts and is meant only for isolated containers and VMs. The value `"disable"` blocks it for the organization.

**The HIPAA configuration and versions.** Where an organization has the HIPAA configuration applied, the built-in starting mode depends on the Claude Code version. An eligible session on v2.1.285 through v2.1.325 begins in Manual mode by default. Terminal and VS Code sessions on v2.1.326 or later begin in auto mode by default. To keep terminal sessions starting in Manual on the newer versions, set `defaultMode` as shown above, and add `disableAutoMode` if auto mode should be unavailable altogether.